Client documents come down from one portal and finished translations go up to another, so a translation agency's developer gives the agent a single "work" folder for both directions.

That folder should be split. The agent uses the browser use tool (`browser_toolset_20260801` with `claude-fable-5-2` on the Messages API) and its optional `file_upload` member, which sets files on a page's file input and is disabled until enabled in `configs`. Safe use depends on a dedicated, allowlisted upload directory that holds only files meant for the task.

If the browser's download directory doubles as that directory, every file a page causes the browser to download becomes uploadable, so untrusted pages help decide what can be sent out. The agency should keep downloads in one place, put only finished translations in a separate upload directory, and have its executor resolve each path, including symlinks and `..` segments, and reject anything outside it.